**Can't update past v2.1.327 yet. My prompt hook is swallowing Code Mode output. Workaround?**

Change the hook. On Claude Code versions earlier than v2.1.328, a `UserPromptSubmit` hook can receive output from Code Mode, the experimental feature in which Claude writes JavaScript that makes tool calls, as a prompt. If the hook blocks it, Claude's reply shows `UserPromptSubmit operation blocked by hook`. Have the hook read the `source` field in its input and skip blocking when the value is `poll_event`. The output then gets through while you stay on your current version. On v2.1.328 or later, these hooks don't receive code output at all.